A Connector Request Block, represented by the `BetaConnectorRequestBlock` object in the Claude API's Connectors API, stops an organization's members from asking for one directory connector. A directory connector is a connector with a listing in the connector directory, and each block covers exactly one of them. The object is what Get Connector Request Block returns. It is part of a beta API offered to Claude Enterprise organizations only, which excludes Claude Platform (Claude Console) organizations and organizations with HIPAA readiness enabled.